**Where to get embeddings when building with Anthropic**

A developer who needs text embeddings (numerical vector representations of strings) will not find an Anthropic model for the job. In the words of the Claude Cookbooks embeddings guide, "Anthropic does not offer its own embedding model." The guide directs developers to a partner company that Anthropic calls its "preferred provider for text embeddings," and that partner is Voyage AI.